Getting hold of the Zoom Video SDK command channel, which carries custom data between participants in a session, takes a different method name depending on the platform. On the Linux and Windows native SDKs the call is `getCmdChannel()`. That name is the wrong one on Web, where the Zoom plugin's example in Anthropic's knowledge-work-plugins repository uses `client.getCommandClient()` instead:

```javascript
await client.join(topic, jwt, userName);
const cmdClient = client.getCommandClient();
```